A software company has created a role that mixes support tickets with some team supervision, and the employment counsel must settle whether it earns overtime. She would like a yes or no. The `wage-hour-qa` skill from the employment-legal plugin in Anthropic's claude-for-legal repository does not make classification decisions in borderline cases. It directs Claude to state the researched rule and flag that the call is close, and a human makes the decision. The skill's sample wording for such a flag reads: "The duties test is borderline — this role could go either way. Recommend classifying as non-exempt to be safe, or getting a formal opinion." When the researched rule gives a clear answer, Claude is told to say so plainly. For her mixed role, if it proves close, she receives the rule and the flag and then decides herself.